Seven mornings passed, but a ski resort's developer counts only five sessions for the agent that writes the daily snow report. Her home-made audit script tallies sessions, so it cannot say whether the other two launches were ever attempted.

Claude Managed Agents (beta header `managed-agents-2026-04-01`) keeps a separate record for this. Each time a scheduled deployment, an agent started on a cron schedule, is triggered, the platform writes a deployment run whose ID begins with `drun_`. It is written whether or not a session was created, which allows failed triggers to be audited apart from the session lifecycle. Listing runs with the Python SDK, which sets the beta header automatically, replaces the tally:

```python
for run in client.beta.deployment_runs.list(deployment_id=deployment.id):
    print(run.created_at, run.session_id or run.error.type)
```

Each attempt prints either its session ID or the error type behind the rejection.